**Q: Our app is pinned to `claude-sonnet-4-6`. Does adopting Managed Agents force a model upgrade, and what are the exact IDs if we do move?**

No upgrade is forced, since `claude-sonnet-4-6` is a supported model for Claude Managed Agents (beta on the Claude API and Claude Platform on AWS). Other supported 4-series IDs are `claude-opus-4-8`, `claude-opus-4-7`, `claude-opus-4-6`, `claude-opus-4-5-20251101` and `claude-haiku-4-5-20251001`. The last two carry a date suffix as part of the ID.

Among the 5-series models, supported IDs include `claude-fable-5-2`, `claude-mythos-5-2`, `claude-opus-5-6`, `claude-sonnet-5-6` and `claude-haiku-5-5`. To stay in the Sonnet family, you can choose `claude-sonnet-5-6`, `claude-sonnet-5-5` or `claude-sonnet-5`.